**Who should decide what an agent remembers**

Developers can build cross-session memory by hand: write facts to a key-value object after a session, then paste them into the opening prompt of the next. In Python, with `store` as that object:

```python
preamble = "\n".join(f"- {k}: {store.load(k)}" for k in store.keys())
```

This pattern works, but the developer must choose every fact to keep and every moment to load it. The model is better placed to make those choices, since it knows during its reasoning what is important and when recall is needed. Handing the decisions to the model inside its tool-use loop is what the Claude API's `memory_20250818` tool does.